**Fields and settings that cannot be used with Threads in the Claude Messages API**

Threads in the Claude Messages API do not support every request field or every organization setting. A request that includes `thread` together with an unsupported field or setting fails with HTTP 400. The value `unsupported` tells the caller which one is responsible, though it is not always present. One fix is to leave `thread` out and send the whole conversation; the other is to change the field concerned. This incompatibility is reported under the error code `thread_unsupported_request`.